Project Owner is enough for the project-level work of setting up customer-owned storage on Google Cloud Storage for Enterprise Frontier Safeguards (EFS, beta). Without it, you need all four of `roles/storage.admin`, `roles/cloudkms.admin`, `roles/iam.roleAdmin`, and `roles/serviceusage.serviceUsageAdmin` on the project. Project Owner doesn't cover policy changes. Those require `roles/orgpolicy.policyAdmin`, held on the Google Cloud organization.